Client-side fallback, the beta Claude SDK middleware that retries a refused request on the next model in a list, is available only on the Messages API. Managed Agents doesn't have it. A developer building with Managed Agents therefore can't rely on this middleware when a turn is refused, and has to handle that refused turn separately.